Not every Claude feature works on the legacy Amazon Bedrock integration, so a developer maintaining code on it should compare the application's needs with the published list of unsupported features. That list, the model IDs, and the global and regional endpoints appear at `https://platform.claude.com/docs/en/build-with-claude/claude-on-amazon-bedrock-legacy.md`. Code on this legacy route can be recognized by two names: it goes through `bedrock-runtime`, and its SDK client class is `AnthropicBedrock`.